# Turning a pasted review checklist into something Claude picks up

Whenever Daniel, an engineering lead, wants a pull request reviewed in Claude Code, he pastes the same paragraph from a notes file. He would like Claude to apply it whenever someone asks for a review.

A skill in the team's Claude Code plugin does this. A skill is a `SKILL.md` file that Claude can load when its description matches the task. Each one is saved in its own directory under `skills/`, for example `skills/review/SKILL.md`:

```markdown
---
description: Reviews a pull request for style and test coverage. Use when asked to review code.
---

Review the changed files. Report style problems first, then missing tests.
```

The `description` in the frontmatter, the block between the `---` lines, tells Claude when to use the skill. Daniel can also run it himself as a command: in a plugin named `my-plugin`, that is `/my-plugin:review`.